Where are the client-side MCP helpers for Java? They ship separately from the core Anthropic Java SDK library, in an add-on artifact named `anthropic-java-mcp`. A Gradle project that already depends on `anthropic-java` for Claude API access gains the helpers by adding a second line, with the version copied from the first so that both match.

```kotlin
implementation("com.anthropic:anthropic-java:3.27.0")
implementation("com.anthropic:anthropic-java-mcp:3.27.0")
```